Asset Fiat Values is a TRES Finance report in the Reference Reports category, with API type `DAILY_ASSET_PRICING`. The tres-report-advisor catalog in the TRES Finance plugin for Claude Code notes that it covers a single 24-hour period with hourly granularity, so pricing across several days requires generating multiple exports. Its one tab, raw_data, has 9 columns: Asset Class, Asset Name, Asset Symbol, Asset Address, Platform, Price, Currency, Price Source and Datetime.